**Q: I edited my Server Card and have been waiting for the MCP Inspector to pick it up on its next poll. How often does it check?**

There is no poll to wait for, because the Inspector never polls cards. It caches a Server Card, the JSON document describing a remote MCP server, in memory for the card's `max-age`, and revalidates it with `If-None-Match`.

To revalidate now, click **Refresh** at the top of the Server Card section in **Connection Info**. **Card JSON** opens the raw card so that you can confirm what the Inspector holds. Both controls are in the web client since Inspector 2.21.0, for Streamable HTTP and SSE connections.